One capital letter is holding up a build at a theater production scheduling app. A developer moved a bucket lookup from C# to Go and kept the filter name `UserProfileIds`.

The lookup is the Claude Platform Admin API's External Storage listing, `GET /v1/organizations/external_storage`, which returns customers' registered buckets for Enterprise Frontier Safeguards (EFS). Its `user_profile_ids[]` filter, which takes up to 10 IDs, is written differently in each SDK:

| Language or tool | Filter |
|---|---|
| Python, TypeScript, Ruby | `user_profile_ids` |
| C# | `UserProfileIds` |
| Go | `UserProfileIDs` |
| PHP | `userProfileIDs` |
| Java | `.addUserProfileId()` |
| Rust | `.user_profile_ids()` |
| CLI | `--user-profile-id` |

Go ends the name in `IDs`, where C# ends it in `Ids`, so the fix is `UserProfileIDs`. Java and Rust set the filter through a method, and the CLI uses a flag in the singular.